# Troubleshooting 401 and 403 responses from an MCP Python SDK server

These entries apply to an HTTP server at `http://localhost:3000/mcp`, built on the Model Context Protocol (MCP) Python SDK, that verifies JWT access tokens with PyJWT.

**The client sends a token and receives `401`.** The SDK issues a `401` challenge when the server's `TokenVerifier` subclass returns `None` from `async def verify_token(self, token: str) -> AccessToken | None`. A valid token would have produced an `AccessToken`. With the error handling below, any `jwt.PyJWTError` other than a connection failure leads to `None`, so look for what made PyJWT reject the token.

```python
except jwt.PyJWKClientConnectionError:
    raise
except jwt.PyJWTError:
    return None
```

**`verify_token` raises `jwt.PyJWKClientConnectionError`.** The first clause lets this exception through on purpose. It means that the JWKS endpoint, where the authorization server publishes its signing keys, is unreachable. Treat it as an outage rather than as an invalid token.

**The client receives `403`.** The token lacks one of the scopes listed under `required_scopes` in `AuthSettings`, such as `mcp:tools`.

**The challenge names no scope.** This is the SDK's normal behavior: it doesn't put `scope` in its challenges. Following a `401`, clients read the scopes from `scopes_supported` instead.

**You need to inspect that metadata.** `scopes_supported` is part of the Protected Resource Metadata (PRM) document. The SDK builds the document from `AuthSettings` and serves it itself, at `/.well-known/oauth-protected-resource/mcp` for this server.

**Authorizing again after a `403` doesn't help.** Some clients respond to a `403` by requesting only the scopes they already have. Step-up authorization, in which a client goes back for additional scope, therefore might not obtain the missing one.